# Decision guide: update the Claude Desktop fleet first, or change the configuration first?

Several changes for third-party (3P) deployments in Claude Desktop v1.40609.0 (2026-08-27) depended on rollout order.

**Deploying an exported configuration with `orgPluginSettings`: update first.** The Setup window's exports and the published bootstrap JSON schema switched to the array form, while the record form stayed accepted until October 7, 2026. Versions before 1.15200.0 understand only the record form and leave plugin tool locks unenforced when handed the array, so the fleet needs to be past 1.15200.0.

**Moving Vertex AI Google sign-in from `oauth` to `inferenceCredentialKind: "interactive"`: check the format.** With nested JSON from a self-hosted bootstrap server or a Setup JSON export, the change had to wait until all desktops ran this release or later, because older ones drop the Google client ID and sign-in stops working. Flat MDM keys, .mobileconfig and .reg files carried no such risk. `oauth` worked until October 7, 2026 (12:00 PM Pacific Time).

**Serving a change that needs a restart: pick a grace period.** `relaunchEnforcementHours`, for served configuration only, accepted 0 to 336 hours and meant 1 hour when unset. At the deadline Claude showed a restart dialog, then restarted itself after 2 minutes of inactivity.

**Leaving deprecated fields in place meanwhile: expect notices.** Each user would see a dismissible warning from September 10, 2026. `disableConfigDeprecationWarnings` hid that first showing but not the reminder in the final 24 hours.

The next release, v1.40609.1 (2026-08-30), listed no user-facing 3P changes. It updated the bundled Claude Code CLI to 2.1.255.